# How to log the speed that each Claude response was served at

Asking for fast mode with `speed: "fast"` and being served at fast speed are separate events, so a log should record the second one. The Messages API reports it in the `usage` object beside the token counts:

```json
"usage": {
  "input_tokens": 8,
  "output_tokens": 12,
  "speed": "fast"
}
```

**Step 1: read the field.** In the Python SDK:

```python
client = anthropic.Anthropic()

response = client.messages.create(
    model="claude-opus-5-5",
    max_tokens=1024,
    speed="fast",
    messages=[{"role": "user", "content": "Summarize today's build failures"}],
)

print(response.usage.speed)
```

Only two values occur, `"fast"` and `"standard"`. A supported model such as Claude Opus 5.5 shows `"fast"` when the request ran at fast speed.

**Step 2: flag a mismatch.** Claude Opus 4.6 has no fast mode, yet a fast request carrying the `fast-mode-2026-02-01` beta header succeeds, runs at standard speed, and reports `"standard"`. On Claude Models on Google Cloud (Anthropic managed), the same request gets a `400` despite the header. Other unsupported models return an error.

**Step 3: log failures by status code.** Going beyond fast mode's rate limits, ramp limits (which apply after a sharp increase in usage), or capacity produces a `429` or `529`.

**Step 4: allow for retry time.** Before automatically retrying a fast mode `429`, the SDK waits out the `retry-after` delay. Continuous token replenishment usually keeps the rate limit delay short, and the call succeeds when capacity is available.

**Step 5: go elsewhere for totals.** The Usage and Cost Analytics API tracks fast mode usage and costs for the whole organization.